The Verification Portal is where a platform begins turning on Enterprise Frontier Safeguards (EFS, in beta, which Google Cloud calls Preview) for Claude Models on Google Cloud (Google managed). Under **Programs**, the platform opens **Enterprise Frontier Safeguards**, finds **Google Cloud projects**, and turns on the project that calls Claude. A project missing from that list is a question for the Anthropic account team. The portal step covers only Anthropic's side. Google's side comes second: the platform asks its Anthropic account team to have Google enroll the same project in EFS.